# Questions About the Credits and License of the pK-12 Train the Trainer Kit

**What is the kit?**
It is the material in the Claude Academy course "AI Fluency for pK-12: Train the Trainer" that a facilitator uses to run an AI Fluency session for pK-12 educators. Everything required for the session sits in one place, and about 10 minutes is the estimated time for reviewing it.

**What does it contain?**
There are three pieces, all ready to use: the deck of workshop slides, the facilitator guide for the presenter, and the learner workbook for participating teachers.

**Who holds the copyright?**
Two organizations do. The notice reads copyright 2026 Anthropic and the American Federation of Teachers.

**Under which license is it released?**
The AI Fluency for pK-12 Train the Trainer kit is released under CC BY-NC-SA 4.0.

**Which framework is it built on?**
Its basis is the AI Fluency Framework.

**Who developed that framework?**
Two professors developed it: Prof. Rick Dakan, at Ringling College of Art and Design, and Prof. Joseph Feller, at University College Cork.

**Are the framework's developers the copyright holders of the kit?**
The credits list them in separate roles. Anthropic and the American Federation of Teachers are named in the 2026 copyright notice, while Prof. Dakan and Prof. Feller are credited as developers of the AI Fluency Framework on which the kit is based.